**Q: Get Skill Version on the Claude API: which headers does it take, and are they mandatory?**

The beta endpoint `GET /v1/skills/{skill_id}/versions/{version}`, which retrieves one version of a skill, defines three headers, and each one is optional:

- `anthropic-version` takes a string, for example `2026-10-21`.
- `anthropic-beta` takes an array of `AnthropicBeta` values.
- `anthropic-workspace-id` takes a string.

Note the type difference: `anthropic-beta` is the only one of the three that is an array rather than a single string. Authentication is sent in addition to these. On `api.anthropic.com`, for instance, a request carries `Authorization: Bearer $ANTHROPIC_API_KEY`.